BAMAgent is Balyasny Asset Management's internal platform for securely deploying agents into approved enterprise workflows. It gives agents the tools and systems they need, but only those tools and systems. In an interview published on September 17, 2026, Chief AI Officer Charlie Flanagan said the firm had been building the platform for six months and that it supported thousands of autonomous agents working 24/7.